**I switched my Agent Skill's Ruby script to `bundler/inline`. Bundler locks the gem versions for me as usual, right?**

It doesn't. `bundler/inline` lets a Ruby script in an Agent Skill's `scripts/` directory declare its gems directly in the file, but there is no lockfile in that setup. The version constraint has to be written out in the script's `gemfile` block, so add one to each `gem` line:

```ruby
require 'bundler/inline'

gemfile do
  source 'https://rubygems.org'
  gem 'nokogiri', '~> 1.16'
end
```

Watch the surroundings as well. If the working directory already has a `Gemfile`, or a `BUNDLE_GEMFILE` environment variable is set, either one can interfere with the inline declaration. Check for both when an inline Ruby script misbehaves.